**Questions and answers on connecting Ashby to Claude**

*What is the Ashby plugin, and where is it listed?*
It is a plugin that connects Ashby to Claude so that users can work with their ATS (applicant tracking system) data. The Claude marketplace lists it at claude.com/marketplace/plugins/ashby under the line "Search, analyze, and act on your recruiting data".

*How does Claude reach the data?*
The listing states that the connection uses secure user-level OAuth, OAuth being a standard for authorizing access between applications. It describes the recruiting data that Claude reaches this way as live.

*Do a user's permissions still apply?*
Yes, according to the listing, which says: "Every request and action respects your existing permissions and your data stays protected." The statement covers requests for information and actions alike.

*How many tools does the plugin list?*
There are 16.

*Which of them are general record lookup tools?*
Four tools have names that refer to records or objects without specifying a kind. They are `search_records_by_name`, `filter_records`, `get_record_details` and `describe_object_fields`.

*Is there a tool for documentation?*
The list includes `search_product_docs`, the only one of the 16 whose name mentions product docs. Together with the four record lookup tools, it accounts for five entries, which leaves eleven others.